Data kept in your own bucket, known as customer-owned storage, currently has no Access Transparency record on Claude Platform, so silence in the Compliance API tells you nothing about it. For an Amazon S3 bucket, AWS CloudTrail in your AWS account is the place to look for Anthropic's calls. For data that Access Transparency does cover, silence means that no view by Anthropic personnel is shown, allowing up to 2 business days for late events. That is how to interpret an Activity Feed that has no `anthropic_access` events.